The Programs page in the Claude Console, at platform.claude.com/settings/programs, is where an organization gets Enterprise Frontier Safeguards (EFS), the beta Zero Data Retention offering, for its own use on Claude Platform.

1. Look for **Enterprise Frontier Safeguards** on the page, and apply if it isn't shown.
2. After Anthropic confirms eligibility, have an Organization Admin accept the terms on that page.
3. Follow the EFS setup guide for your platform.